**transcript-extracts.txt: header and verbatim quotes**

`/tmp/earnings-preview/transcript-extracts.txt` is written in Phase 2 of the S&P Global plugin's `earnings-preview-single` skill (anthropics/financial-services). Claude is told to create it while the earnings transcript is still in context, without waiting. It opens with details of the call, followed by four quote slots that must be copy-pasted, never paraphrased:

```
TRANSCRIPT_SOURCE: [Call Name, e.g., "Q3 2025 Earnings Call"]
KEY_DEV_ID: [key_dev_id]
CALL_DATE: [date]
FISCAL_QUARTER: [Q# FY####]

=== VERBATIM QUOTES (copy-paste exactly — do NOT paraphrase) ===
QUOTE_1: "[exact text from transcript]"
SPEAKER_1: [Name], [Title]
CONTEXT_1: [1 sentence on where this appeared — prepared remarks or Q&A]
```